**Q: I'm hunting for the scope behind "Get conversation interactions" in Zoom Revenue Accelerator and can't find one with "interactions" in the name. I also need analysis and scorecards.**

The interactions scope is named after participants, which is why that search fails. The granular scopes reference in the Zoom plugin, a partner-built Claude plugin in Anthropic's knowledge-work-plugins repository, lists these OAuth scopes for the three Revenue Accelerator endpoints:

- "Get conversation interactions": `zra:read:conversation_participants`
- "Get conversation content analysis": `zra:read:conversation_analysis`
- "Get conversation scorecards": `zra:read:conversation_scorecards`

Each is also listed in an `:admin` form, namely `zra:read:conversation_participants:admin`, `zra:read:conversation_analysis:admin` and `zra:read:conversation_scorecards:admin`. All three are read scopes under the `zra:` prefix that Revenue Accelerator uses.